**Q: Claude Code on Google Cloud's Agent Platform: since updating, `sonnet` requests ignore the region in my Sonnet `4_5` variable. Why?**

They read a different variable now. Claude Code 2.1.332 (November 25, 2026) changed requests for the `sonnet` alias, along with background requests, on Agent Platform to take their region from `VERTEX_REGION_CLAUDE_5_5_SONNET`. If only the `4_5` variable is set, those requests go to `CLOUD_ML_REGION` or to `us-east5`. To control where they go, set the new variable:

```
export VERTEX_REGION_CLAUDE_5_5_SONNET=<your-region>
```

The same release changed the `sonnet` alias on Agent Platform to Sonnet 5.5.